**Computer class versus browser class: option lists**

The computer toolset class (beta, Claude Python and TypeScript SDKs) takes `configs`, `confirm`, and `tool_configs` (`toolConfigs` in TypeScript). The browser toolset class takes the same three and adds `url_policy` (`urlPolicy`), `file_policy` (`filePolicy`), and the state report, set by the `_browser_state` method in Python or `browserState` in TypeScript. Every option on both classes is locked once the instance is constructed. `MyBrowser` and `MyDesktop` below are your own driver classes.

```typescript
const browser = new MyBrowser(backend, { urlPolicy });
const desktop = new MyDesktop(display, { confirm });
```